Every quarter for a year, a startup founder's team has hit all of its goals, and she has begun to wonder whether the bar is set too low. According to the metrics-review skill in Anthropic's product-management plugin, it is: a team confident of hitting all of its OKRs has set ones that "are not ambitious enough."

OKRs are Objectives and Key Results, qualitative goals paired with quantitative measures. The skill says they should be ambitious but achievable, and that they should be uncomfortable. It supplies a number as well: for stretch OKRs, 70% completion is the target. The founder can apply this while drafting next quarter's set by asking whether the team feels sure of reaching every one. If so, she raises them, keeping them within reach, and treats 70% completion as the aim for those that are stretch OKRs.